# Inline or file mode for `OTEL_LOG_RAW_API_BODIES` in Claude Code

Setting `OTEL_LOG_RAW_API_BODIES` makes Claude Code log the OpenTelemetry event `claude_code.api_request_body` for API request attempts. In either mode the event names the `model` and the `query_source`, which is the subsystem behind the request. The two modes differ in where the request content goes.

| | Inline mode | File mode |
|---|---|---|
| Variable value | `1` | `file:<dir>` |
| Content attribute | `body` | `body_ref` |
| Truncated | At the content limit, 60 KB by default | No |
| Unit of `body_length` | UTF-16 code units | UTF-8 bytes |
| `body_truncated` | `"true"` if cut, otherwise absent | Absent |

**Choose inline mode** when you want the content on the event record itself. The `body` attribute is the JSON-serialized set of Messages API request parameters, such as the system prompt, messages and tools. Extended-thinking content from prior assistant turns is redacted there. A request larger than the limit is cut short, and `body_truncated` set to `"true"` flags it.

**Choose file mode** when you need every request complete. The event then carries `body_ref`, the absolute path of a `<dir>/<uuid>.request.json` file with the untruncated body, and omits `body`. Reading the content means opening that file.

**Watch the units when switching.** `body_length` always reports the length before any truncation, but the measure changes with the mode. The same request can show different numbers under `1` and under `file:<dir>`, so lengths from the two modes should not be compared directly.